Two rows, not one, is the expected result when a wallet holds ETH on both Ethereum and Arbitrum and its TRES Finance balances are compared with DeBank. The Ethereum balance pairs with the DeBank entry marked `chain: "eth"`, and the Arbitrum balance with the entry marked `chain: "arb"`, because native tokens are paired by symbol plus chain before anything else is tried. This default matching method is set by the `tres-asset-balance-validation` skill in the TRES Finance plugin for Claude Code.